Localizing a mobile puzzle game means checking the same store listing and menu text in dozens of languages, and the studio's developer expects the job to split across several agents.

For any job that uses more than one agent, Claude Managed Agents (Anthropic's hosted agent service) offers dynamic workflows. Setting them up takes three steps. First, the agent config, which holds the tools, skills, model and system prompt, gets this entry:

```yaml
multiagent: {type: "multiagent_20261001", workflows: {type: "enabled"}}
```

Second, the system prompt gets a line saying which kinds of tasks call for a workflow run, such as "Start a workflow run when the same review must be repeated across many languages."

Third, the session, meaning the individual run, needs a budget, because every agent in a workflow run uses tokens. The budget amount is in cents, so "500" is $5.